**Before I email the whole company about Claude's Microsoft 365 connector, what's a quick way to prove it works?**

Run a read test whose answer you can verify, or have a member run it. Connect a work or school account to the Microsoft 365 connector, then start a new conversation in Claude. Select **+**, find **Microsoft 365** under **Connectors** or **Plugins**, and turn it on. Ask Claude to find a document that you know is stored in SharePoint, and compare its answer with what SharePoint itself shows. If write tools are on, follow up with a write test too. Should the request fail on a Team or Enterprise plan, check which Microsoft permissions your tenant has approved.